To save time, a developer at a car rental firm wrote a script that looks up image digests in the registry and then checks their signatures. It deploys the stack connecting claude.ai to the fleet-status MCP server whenever the check passes.

The script has a gap: older signed releases also pass the signature check. For an MCP tunnel in Claude Enterprise, the chart version and the three digests must come from the MCP tunnel releases page, and the registry is the wrong place to get them. The digests cover the chart, `tunnel-gateway` and `tunnel-client`, and each starts with `sha256:`. She uses the version and digests in place of placeholders such as `<gateway-digest>`, both when verifying and in later deployment steps.

The releases page also gives the new value for cosign's `--certificate-identity-regexp` if the signing identity changes.